**Entries in our allow list were copy-pasted from various places. If they look right, they are right, yes?**

Not necessarily. Unicode characters in domain names can slip past the domain filters on Claude's web search and web fetch tools through a homograph attack, in which a look-alike character stands in for a familiar letter. For instance, `аmazon.com` spelled with a Cyrillic `а` appears identical to `amazon.com`, yet it is a different domain.

Keep `allowed_domains` and `blocked_domains` ASCII-only, and audit the entries you already have for non-ASCII characters. Reading them by eye won't catch this, but a short Python check will:

```python
entries = ["example.com", "docs.python.org"]
print([d for d in entries if not d.isascii()])
```